IdP role mappings in Claude Enterprise map a group from the identity provider (IdP) to a role such as Owner. An organization that uses them should put its Owners, at least two people, in the group mapped to Owner before saving the mapping. The order matters. Once mappings are on, a direct role assignment alone won't restore access. Only the Primary Owner, who is never auto-removed, can restore it.